# How to stream a tool's input in the Python SDK

This how-to uses Anthropic's Python SDK and the Claude API to print a tool's input while `claude-opus-5-6` writes it. The feature is fine-grained tool streaming, which sends tool input without buffering or validating it on the server.

1. Add `"eager_input_streaming": True` to the user-defined tool, next to `name`, `description` and `input_schema`.
2. Make the request a streaming one with `client.messages.stream(...)`.
3. Loop over the events and print `partial_json` from each `input_json` event.
4. Call `stream.get_final_message()` and read `block.input` from blocks of type `"tool_use"`.

```python
client = anthropic.Anthropic()

with client.messages.stream(
    max_tokens=65536,
    model="claude-opus-5-6",
    tools=[
        {
            "name": "make_file",
            "description": "Write text to a file",
            "eager_input_streaming": True,
            "input_schema": {
                "type": "object",
                "properties": {
                    "filename": {
                        "type": "string",
                        "description": "The filename to write text to",
                    },
                    "lines_of_text": {
                        "type": "array",
                        "description": "An array of lines of text to write to the file",
                    },
                },
                "required": ["filename", "lines_of_text"],
            },
        }
    ],
    messages=[
        {
            "role": "user",
            "content": "Can you write a long poem and make a file called poem.txt?",
        }
    ],
) as stream:
    for event in stream:
        if event.type == "input_json":
            print(event.partial_json, end="", flush=True)
    final_message = stream.get_final_message()

print()
for block in final_message.content:
    if block.type == "tool_use":
        print(f"Complete tool input: {block.input}")
```

A long poem makes the input big enough to watch as it arrives piece by piece. Printing begins as soon as Claude starts a parameter, and the printed pieces add up to the complete input. Expect pieces that are usually longer than those from buffered streaming, with fewer words split in the middle. These are the ordinary streaming events of standard tool use; the field changes when the input arrives and whether the server has validated it.